A legal operations manager is drawing up a list of tasks where her department might try an AI assistant first. She would like to know what other legal teams have already put one to work on, and whether a single tool was enough for them.

Anthropic answered both questions in its May 15, 2026 article "Deploying Claude across the legal industry." By Anthropic's account, legal teams across the industry were running Claude in six kinds of work: contract review and redlining, M&A diligence, privacy impact assessments, regulatory monitoring, litigation prep, and outside counsel oversight. On the second question, Anthropic said most of these teams were running more than one Claude product to do it. The products it named were Chat, Claude Cowork, Claude for Microsoft 365, and Claude Platform, each matched to a different kind of work.